**A cancel tool is useless without something to pass it**

Suppose you give Claude a tool that stops background work and expects an identifier as input. Claude can use it only if it has been told that identifier. A related problem appears when multiple async calls overlap on the Claude API: Claude has to work out which output came from which call, and repeating the identifier in every late result can help. So include it from the start, in the `content` of the first `tool_result` marked `"status": "running"`, known as the running result.